**Security review question: what risk remains after a workload authenticates to the Claude API through Workload Identity Federation?**

The main one sits upstream. Workload Identity Federation accepts a JWT signed by your identity provider (IdP) and returns a short-lived Anthropic access token, so the authentication can be no stronger than the IdP doing the signing. A short token lifetime reduces the harm when a token leaks, but federation by itself is not a complete security solution. For defense in depth, combine it with the controls that your IdP already supports. Workload identity binding, conditional access and audit logging are the ones to look at.